# FAQ: who or what incurred the cost?

These answers concern Get Cost By Dimension, the Claude API's beta endpoint at `GET /v1/organizations/analytics/cost`.

**How do I see spending by federated identities?**
Filter with `actor_types[]=federated_actor`. A federated identity has no tagged ID, so it cannot be listed in `actor_ids[]`. The other accepted types are `api_actor`, `service_account_actor` and `user_actor`.

**Can deleted users be removed from a per-person report?**
Yes. Group with `group_by[]=actor`, which is a prerequisite, and set `exclude_deleted_users=true`; the default is false. Rows whose actor is a `user_actor` marked `deleted: true` are dropped, while rows for any other actor type and rows with a null `actor` always stay.

**After excluding deleted users, a page has fewer rows than `limit`. Is that the end?**
Not necessarily. A short page is possible with this option, so check `has_more` and follow `next_page`.

**Why does `claude_tag_user_ids[]` return nothing for a colleague's claude.ai ID?**
That filter covers Claude Tag (Claude in Slack) and expects a Slack user ID such as `U0123ABCDEF`. It also never matches usage from outside Claude Tag, or Claude Tag usage that isn't attributed to one single user.

**How do I trace cost to a Claude Managed Agents agent rather than a person?**
Use `agent_ids[]` to keep sessions of chosen agents, or `group_by[]=agent_id` to compare agents. For sessions started by particular deployments, use `deployment_ids[]` or `group_by[]=deployment_id`. For sessions that ran in particular environments, use `environment_ids[]` or `group_by[]=environment_id`.